Halfway down a proposal from Claude Code, Amara spots a problem. She asked for CSV export in her school's attendance tool, and step four adds a dependency that she would rather avoid. She wonders whether to accept it all and fix the code afterward.

She should fix the plan now. The proposal came from plan mode, in which Claude can't edit files and instead explores and presents a plan of action. The user's job at this point is to review the plan and decide whether it meets their criteria. If it falls short, the user asks Claude to revise specific areas.

Amara replies that step four should use what the project already has, then reads the revision. This review is the best place to course-correct in Claude Code, because no code has been written yet.